Inference hooks turn off when a Claude Enterprise organization moves from the chat-only HIPAA configuration to the unified HIPAA configuration. Requests are not inspected while the hooks are off. An Owner restores them in Organization settings under Data and privacy > Inference hooks, first turning on hooks and then turning on Enforce verdicts. Before the move, the organization should plan who will do this right away.